**What happens after an MCP charter is submitted**

Once the author of a charter for a Model Context Protocol (MCP) working group or interest group has run `npm run prep`, pushed, and opened a pull request, the submission moves to review. How that review works is laid out in the requirements titled "Amending or retiring a group", which also govern later changes to the charter. The person who carries out the review is an MCP Core Maintainer.